`usage.cache_creation` on a Claude Managed Agents (beta) session reports cache-creation tokens under two cache lifetimes.

```json
{
  "cache_creation": {
    "ephemeral_5m_input_tokens": 2000,
    "ephemeral_1h_input_tokens": 0
  }
}
```

Cache entries default to a TTL (time to live) of 5 minutes. Turns that follow one another inside that window benefit from cache reads, and cache reads reduce per-token cost.